A staff scientist decides to loosen one choice in an otherwise sound project plan. It feels too small to justify redoing the whole planning process, but she worries that her documents will start contradicting each other.

For this case, the iteration protocol of the Skill 9 Meta-Framework, in the scientific-problem-selection skill of Anthropic's Bio-Research plugin, gives three steps for a minor refinement. First, update the specific document affected; the framework's own example is adjusting the parameter strategy. Second, check downstream effects by asking whether the change alters anything else. Third, update the integration document so that everything stays coherent.

She edits her Parameter Strategy Document, looks through the later outputs for anything that depended on the old choice, and revises the integration document to match.